**Size limit on Claude Code's `--settings` file**

The `--settings` flag in Claude Code should point at a regular JSON settings file under 2 MiB. When the file is larger than 2 MiB, `claude` doesn't load it and exits with code 1 at startup:

```text
Error: Settings file exceeds the 2MiB limit: /path/to/settings.json
```

Before v2.1.214, Claude Code read the file with no size check, so a multi-gigabyte file or a device file such as `/dev/zero` grew memory without bound.